**Q: Which metrics come back for each project in the chat project analytics response?**

The `data` array from the Claude API's Get Chat Project Usage endpoint (`GET /v1/organizations/analytics/apps/chat/projects`, Claude Enterprise, `read:analytics` scope) holds `AnalyticsProjectActivity` rows. Each identifies the project with `project_id` (tagged, like `claude_proj_...`) and `project_name`, then gives three counts:

- `message_count` is how many messages were sent in the project on the requested day.
- `distinct_user_count` is how many different users used it. For a date range (requested with `starting_date`), it is an exact distinct count recomputed over the window and never daily values added up.
- `distinct_conversation_count` is how many distinct conversations the project had. It is null on aggregated rows where that count cannot be computed, so your code should handle null.